**Q: My job involves reading long contracts, and I'd love for Claude to condense them. Does Anthropic have a worked example aimed at that kind of material?**

Yes. The Claude Cookbook has a guide called "Summarization with Claude," written by Alexander Bricken and published August 7, 2024. It teaches document summarization with Claude and puts particular emphasis on legal documents, because those are often long and tedious to read, especially where there is a lot of fine print and legal terminology. The examples are in Python and call Claude through the `anthropic` package. Beyond producing summaries, the guide explores how to evaluate their quality and how to improve performance systematically, and it gives you a framework for applying the same techniques to your own use cases.